Release managers, the primary and secondary coordinators of each Model Context Protocol (MCP) specification release, receive working access from the Core Maintainers under SEP-3398, the release cycle proposal accepted 2026-10-14. That access covers what their duties require, including repositories, release tooling, the review queue for proposals, and communication channels. Both managers, not only the primary, get it, and both are invited to all Core Maintainer meetings.